A one-time credit of $1,000 was among the benefits that Anthropic announced on October 6, 2026. It applies to the first-party Claude API and is provided through the Claude Console. The amount is listed separately from the discounts and credits that partners offer under the same announcement. Those who can get the $1,000 are members of Claude Startups.